**I divided total tool calls by total responses from my Claude Messages API run and got 0.6. Does that prove parallel calls are off?**

No, because the denominator is wrong. Responses that contain only text pull that ratio down without telling you anything about batching. The check for parallel tool use counts only responses holding at least one `tool_use` block, which is Claude's request to run a tool. Add up the `tool_use` blocks in those responses and divide by how many such responses there are.

An average greater than 1.0 indicates that parallel calls are happening. For example, 12 `tool_use` blocks across 5 tool-calling responses average 2.4. A result of exactly 1.0 means each tool-calling response held a single call, so check your tool result formatting and your prompting.